Anthropic's xlsx skill, in the anthropics/skills repository, cautions that a successful run of its `recalc.py` script proves formulas evaluate, not that they are right. An off-by-one range or a reference to the wrong row produces a clean, error-free file with wrong numbers. The skill advises Claude to write 2–3 formulas first and check that they pull the expected values before building out a grid.